Where the work executes is what separates Claude Code's scheduling features. If a job should run away from the user's computer, the fitting choice is a cloud scheduled task, a research preview feature once named routines. If the job should instead be scheduled locally, on the person's own machine, two other features do that: Desktop scheduled tasks and the `/loop` command.